An engineering manager, Tomás, gets a question from two contractors. One has a Max plan on a MacBook, and the other uses Claude through a third-party provider. Both want to watch their iPhone app run next to the chat, and Tomás has to say who can.

The feature they mean is the iOS Simulator pane, which streams an app running in Apple's iOS Simulator beside the conversation. It is a public beta in Claude Code Desktop on macOS. The Pro, Max, Ultra, Team, and Enterprise plans include it, so the contractor on Max is covered. The second contractor is not, because the pane isn't available to anyone using a third-party provider. One more exclusion applies on the Enterprise plan: organizations that have a HIPAA configuration enabled don't get the pane.